# Design note: a usage panel for Managed Agents sessions

This panel draws on `GET /v1/sessions/{session_id}/events` in the Claude API's Managed Agents beta.

**Token rows.** Token counts come in a `BetaManagedAgentsSpanModelUsage` object with four numbers: `input_tokens`, `output_tokens`, `cache_creation_input_tokens` (used to create prompt cache) and `cache_read_input_tokens` (read from prompt cache). The panel treats `speed` as optional. That field gives the inference tier at which the request actually ran, `standard` or `fast`, mirrors `usage.speed` on `/v1/messages`, and exists only while the fast-mode beta is active.

**Grading rows.** An outcome evaluation cycle finishes with a `span.outcome_evaluation_end` event. Its `usage` is already the sum over every grader model request in that cycle, so the panel shows one row per cycle, keyed by `outcome_id` and `iteration`. The row displays the verdict from `result` and the human-readable `explanation`, which for `needs_revision` says which criteria failed and why. `outcome_evaluation_start_id` links the row to its start event.

**Thread list.** A `session.thread_created` event reaches the parent thread's output stream whenever a child thread is created. The panel lists each child by `session_thread_id` (an `sthr_` ID) and `agent_name` (the callable agent it runs). Threads are grouped by `workflow_run_id`, with a separate group for `null`, the value for threads that no workflow run created.

**Budget banner.** A `session.status_idle` event with stop reason `budget_reached` triggers a banner. The text must not assume that the money ran out. Either tracked list cost reached the budget, or usage includes a model without a list price, which the budget cannot measure. The banner offers raising the budget first, and removing it when the raise is rejected for lack of a list price.